**The Coinbase Connector for Claude**

The Coinbase connector brings a view of a person's Coinbase account into Claude. It is listed in the Claude marketplace on claude.com, at https://claude.com/marketplace/plugins/coinbase, under the short description "View Coinbase balances, orders and market data."

According to the listing, the connector covers two kinds of information. The first belongs to the user's own account: balances, portfolios, past orders and fees can all be checked. The second concerns the market, where users can look up products and market prices.

Access is read-only, meaning that the connector displays information and does not trade. The listing states the limit in one sentence: "Access is read-only; to preview or place trades, use the Coinbase app." The restriction covers two steps. Placing a trade happens in the Coinbase app, and so does previewing one.

The connector's capabilities are packaged as tools, the individually named operations that it makes available in Claude. There are 14, and every name begins with the prefix `coinbase_`. Eleven of them fall into families for orders, portfolios and products. Three stand outside those families:

- `coinbase_balance`
- `coinbase_fees`
- `coinbase_agent_controls_get`

The first two names correspond to the balances and fees that the listing says users can check. The third appears first in the listing's alphabetical tool list.